**Two weeks budgeted for an admin ticket**

The project plan at a bicycle maker has a line reading "ask the Microsoft admin to authorize our Claude upload report." The report should list how each uploaded spec sheet was classified.

That line can be deleted. Microsoft Purview sensitivity labels (classifications such as Confidential) appear in the Compliance API's `purview_sensitivity_labels` field because Anthropic reads them out of the uploaded file itself. Microsoft Purview requires no setup, and nothing has to be turned on. The feature is in beta for Claude Enterprise organizations; some, such as those with zero data retention or on a HIPAA-ready Enterprise plan, don't get labels.

The plan does need a note on what the values mean. They come from the file, so any person able to edit it can alter or strip them before uploading. The report shows what the file carried at upload.